**A quiet week after adding Claude**

Noor, an engineering manager, added Claude to her team's Slack channel and expected steady commentary. After a week of near silence, she is drafting a bug report.

Silence is normal for Claude Tag. Under **Respond automatically**, the default option of a channel's **How Claude participates** setting, Claude does one of five things with each channel message:

1. Nothing.
2. An offer to help with a next step.
3. A short reply in a thread under the message.
4. A working session in the message's thread.
5. A hand-off to work already in progress in another thread.

Doing nothing is the usual outcome, especially in a channel where nobody has told Claude which kinds of messages to answer. Noor can tell Claude in the channel which kinds to pick up and ask it to remember, or include `@Claude` to guarantee a reply.